# How to withdraw a pending call, and what withdrawal can't promise

Suppose an agent in Claude Managed Agents (beta) with async tools has a script whose deploy call is waiting for your confirmation, and you've decided that the deploy must not happen. A script is how the agent uses its tools in such a session. The server *closes* a call by writing an error result for it.

**Option 1: remove the tool.** On the primary thread, update the agent's tools and drop the one that the waiting call uses. The server closes the call, and the script receives the error and carries on. The session can therefore move to `running` although you sent no event. The close isn't always immediate: it can wait for the thread's next run, for instance after your next `user.message`. A confirmation sent during that gap doesn't allow the call.

**Option 2: interrupt the agent.** An interrupt ends the script. Whenever the server ends a script, it closes the script's open calls, and calls that wait on you are included.

The same closing happens without your request when:

- the agent ends the script,
- the server can't resume the script,
- the thread's open scripts exceed their memory limit,
- a rule at the budget cap ends the script,
- an error ends the scripts, or
- a stop other than the budget fails a workflow run's thread.

**Check where the tool runs.** In a self-hosted sandbox, closing is not a guarantee. A worker can still execute a call that the server has closed, such as when the worker next claims the session. If the deploy runs there, neither option is enough to prevent it, because both work by closing the call.